**`SKILL.md` and `references/` in the `mcp-server-dev` skills**

Each agent skill in the `mcp-server-dev` plugin for Model Context Protocol (MCP) development ships as a `SKILL.md` file together with a `references/` folder. The folder holds supporting material, namely auth flows, tool-design patterns, widget templates and manifest schemas, and the agent reads it on demand. These files follow the open Agent Skills format, so they work with any agent that implements that standard.